`storage_not_attachable` is an HTTP 400 error in the Claude API's beta External Storage feature, where External Storage is a bucket registered from an organization's own cloud account. It means this storage can't be attached to the setting named in `field`, the request field at fault. The error's `message` says why. `BetaStorageNotAttachableErrorDetails` has two fields:

```
error_code: "storage_not_attachable"
field: string
```